**Rendering files that an MCP server returned (TypeScript Agent SDK)**

When an MCP tool answers with `resource_link` blocks, Claude receives them as text lines inside the `tool_result` block, which an app shouldn't parse. From Agent SDK v0.3.257, the same links come in structured form as `SDKMcpResourceLink` objects in the `resourceLinks` array of the user message's `tool_use_result`. The list may be incomplete: no more than 50 links are kept for a result, and Claude Code adds none after the array hits 64 KiB of serialized JSON. Subagent results and results without links have no `resourceLinks` member at all.

```typescript
function hasLinks(message: SDKUserMessage): boolean {
  const result = message.tool_use_result as { resourceLinks?: SDKMcpResourceLink[] } | undefined;
  return result?.resourceLinks !== undefined;
}
```